A biotech startup runs Claude Desktop on Google Cloud, and its administrator would like scientists to log in with the Google accounts they already use each day.

The company's `inferenceProvider` is `anthropicGoogleCloud`, which stands for Claude Models on Google Cloud (Anthropic managed). The managed setting that picks how users authenticate is `inferenceCredentialKind`, and its value `interactive` means Sign in with Google here. Claude Desktop v19.28495.1 (2026-12-15, also covering 19.28495.0) made that value work with the provider `anthropicGoogleCloud`.

So the administrator keeps `inferenceProvider` at `anthropicGoogleCloud` and sets `inferenceCredentialKind` to `interactive`. Version matters: the provider value first shipped in v19.9903.0 (2026-12-10), five days before this pairing worked, so she updates the scientists' computers first.